People keep trying to run Tomasz's code review prompt without pasting in any code. His Model Context Protocol (MCP) server lists the argument by name only, so nothing explains what goes there or says that it can't be skipped. He has resorted to writing "MANDATORY" into the argument's name.

Two optional fields of `PromptArgument`, the MCP 2026-07-28 type describing an argument that a prompt can accept, do this job properly. The string `description` gives a human-readable description of the argument, and the boolean `required` states whether the argument must be provided. Tomasz restores the plain name and declares the argument like this:

```json
{
  "name": "code",
  "description": "The code to review",
  "required": true
}
```

A client reading this entry now has both an explanation to show and an explicit flag saying that the value has to be supplied.